**`grant_type` set to `refresh_token` for Claude sign-in apps**

Setting `grant_type` to `refresh_token` turns a token request into a refresh for signing in with Claude, a Beta Service. The request also carries the app's `refresh_token`. An app sends it whenever it needs a current ID token, such as when confirming that a person's access hasn't ended. Sign-in has refresh rules of its own, and they replace the refresh rules given in OAuth endpoints and parameters and in Refresh the OAuth tokens, which cover only billing connections.